**The to-do list vanished after switching models**

Kenji builds mobile games and likes watching Claude Code keep a running checklist during long refactors. After he switched to a different model, the checklist stopped appearing.

The cause was a change in Claude Code 2.1.268 (September 10, 2026). The task-tracking tools, TaskCreate, TaskGet, TaskUpdate, TaskList and TodoWrite, became offered only on these models:

- Claude 3.x
- Opus 4.0–4.7
- Sonnet 4.0–4.6
- Haiku 4.5

On any other model, Kenji enables them by setting `CLAUDE_CODE_ENABLE_TODO_TOOLS=1` before he starts Claude Code:

```bash
export CLAUDE_CODE_ENABLE_TODO_TOOLS=1
claude
```

If he goes back to a listed model such as Sonnet 4.6 or Haiku 4.5, the tools are offered without the variable. It is needed only for models outside that list.